**How to confirm that an eval measures the lever you plan to pull**

Suppose you intend to improve a Claude agent by working on one mechanism, such as a tool, a memory store or an instruction file. The eval, your graded case set, is supposed to respond to that mechanism. An eval with sound cases, harness, metrics and grader may still be unable to detect the change, so run these steps ahead of the first full pass and repeat them before round 1 of a hillclimb (iterative tuning against the eval).

1. Turn the mechanism off and run the eval. The score should fall.
2. Turn the mechanism on and read the transcripts. Confirm that it engages in them, for example that the tool is being called.
3. Compare the two scores. If the number barely moves in either direction, the eval is not measuring this lever.
4. Rebuild the number you will report from the per-case `grade` values. An aggregate field can hide a sum mistaken for a mean, or a per-rep value mistaken for a per-case value, and either mixup can create a phantom breakthrough.
5. Compute the noise floor on the target metric from the baseline run at its actual rep count. For n cases and R reps, this is the half-width of the 95% confidence interval on the paired difference at that n × R.

Steps 1 to 3 show that the score depends on the mechanism, step 4 shows that the score is calculated correctly, and step 5 shows how much noise surrounds it. Running them early avoids paying for several rounds before finding that the eval could not see the effect.